# Reply to a colleague: do we have to build our own PDF skill for Claude Managed Agents?

Hi Tomás,

You asked whether the invoice agent needs a home-grown skill for reading PDFs and filling spreadsheets. It does not. Claude Managed Agents has pre-built Anthropic skills for common document tasks covering PowerPoint, Excel, Word and PDF, and the agent definition refers to them by name. With the TypeScript SDK:

```ts
const agent = await client.beta.agents.create(
  {
    name: "Invoice Agent",
    model: "claude-opus-5-6",
    system: "You process supplier invoices.",
    skills: [
      { type: "anthropic", skill_id: "pdf" },
      { type: "anthropic", skill_id: "xlsx" },
      { type: "custom", skill_id: "skill_abc123", version: "latest" },
    ],
  }
);
```

The third entry is where our own work should go. We currently paste the same two pages of invoice-coding rules into every conversation. A prompt is a conversation-level instruction for a one-off task, which suits a request such as "leave out the March invoices this time". The coding rules never change between conversations, so they fit a skill: a reusable, filesystem-based resource that loads on demand and removes the repetition. The ID `skill_abc123` is a stand-in for whatever ID our custom skill receives.

You also asked about headers. Two separate APIs are involved. Custom skill definitions are managed through the Skills API, which is out of beta, so those calls carry no beta header. Creating the agent is a Managed Agents operation and uses `managed-agents-2026-04-01`. Keep that value on the agent side of the integration only.

Regards,
Mei